On upgrade night at a bicycle-share company, Helm refuses to deploy the software that connects Claude to the dock-status server. It prints `chart reference digest mismatch`, and the error shows the registry's digest, which looks easy to paste into the command.

The software is the stack for an MCP tunnel in Claude Enterprise, and pasting that value is the wrong fix. The registry's digest can belong to a replaced chart, so the error message is not a safe place to get it.

The engineer should look at two values in her own Helm command: the chart version and the digest. She compares them with her team's records or with the MCP tunnel releases list. If both values are correct and Helm still stops, she contacts her Anthropic account team.